# Worked Example: Offering, Booking and Moving a Visit in GoHighLevel

This example follows one customer's appointment through four skills of Appointment Booking for GoHighLevel, a MakeBox plugin in the Claude marketplace. Each skill handles one kind of request.

**Step 1: finding an opening.** The user asks, "When am I free?" Questions about open slots, availability or the next opening belong to `find-free-times`. The skill looks up free appointment times in a GoHighLevel calendar and turns them into an offer for the customer.

**Step 2: making the booking.** The customer picks one of the offered times, and the user asks to put it in the calendar. That request fits `book-appointment`, which enters an appointment in a GoHighLevel calendar. It works for an existing customer and for a new one. The booking is made after approval.

**Step 3: changing the time.** Later the customer wants a different slot, so the user asks to reschedule. The `move-or-cancel-appointment` skill shifts a GoHighLevel appointment to another time, with a free time checked first and the change made after approval. Had the customer called off the visit, the same skill would cancel it, again after approval.

**Step 4: reviewing the result.** The user asks, "What is on my calendar this week?" The `show-schedule` skill displays the GoHighLevel calendar for today, tomorrow or this week. It gives each visit along with its customer, time and status.